**Q: I'm building a little dashboard for our plugins. What do the nested objects in the create response look like, like the contents list, the scan result and who made it?**

An example response from Create Plugin (`POST /v1/organizations/plugins`, Claude Enterprise organizations only) shows all three:

```json
{
  "components": [
    {"description": "description", "name": "review-pr", "type": "skill"}
  ],
  "content_scan": {
    "assessment": "warn",
    "reason": "credential_exposure",
    "status": "completed"
  },
  "created_by": {
    "email_address": "user@example.com",
    "type": "user_actor",
    "user_id": "user_01WxYzAbCdEfGhJkMnPqRsTu"
  }
}
```

The `components` entry has `description`, `name` and `type`, while `content_scan` has `assessment`, `reason` and `status`. This `created_by` is a `user_actor` with `email_address` and `user_id`; an Admin API key appears as `api_actor` instead. All three fields can be `null`.